A florist's delivery agent should be able to run shell commands and check on orders, and its developer wants the shop's server to answer exactly those two tools. In the Claude Managed Agents beta, a self-hosted `EnvironmentWorker` takes a `tools` option (`ToolsFunc` in Go). The option is a factory: it receives the session's `AgentToolContext` and returns the list of tools. Leaving it out gives the standard agent toolset. In Python:

```python
worker = EnvironmentWorker(
    client,
    environment_id=environment_id,
    environment_key=environment_key,
    tools=lambda env: [beta_bash_tool(env), get_order_status],
)
```

Here `beta_bash_tool` comes from `anthropic.lib.tools.agent_toolset`, and `get_order_status` is the shop's own function decorated with `@beta_async_tool`. The worker answers no tool outside the returned list, so every tool the agent can call has to appear in it.